Not every set of host rules for Claude Tag can be edited programmatically. For certain Bundles, which carry the domain entries that allow or block Claude's network requests, claude.ai is the only place to make a change, and the Claude Tag API (beta, Claude Enterprise organizations only) can't modify them. One Bundle in this claude.ai-only group is the one attached by an on-call setup.